**Enforcing a Claude Code rule that survives permission-mode changes**

To stop a tool call no matter which permission mode a user picks, put the rule in something that runs earlier than the mode check. Claude Code's `PreToolUse` hooks run that early in all modes, `dontAsk` among them, so neither `bypassPermissions` mode nor the `--dangerously-skip-permissions` flag gets around them. Have the hook return `permissionDecision: "deny"`. The block isn't absolute in every setup. Without managed settings or a `managed-mcp.json` file on the machine, and without Team or Enterprise `/login` credentials in use for the session, a mod can still approve the call.